The Plugins API, a part of the Claude API that includes the List Plugins endpoint `GET /v1/organizations/plugins`, is limited to Claude Enterprise organizations. Two kinds of organization are explicitly excluded. Claude Platform organizations, also called Claude Console organizations, cannot use it. Organizations that have HIPAA readiness enabled cannot use it either.